On his second week, a paralegal is asked to find out which team is handling a vendor's request and what tasks remain open. His account in the department's legal system shows only part of the workspace, and he wonders whether asking Claude would show him more, or less.

If the department uses Sandstone, a system for managing legal work, the Sandstone connector gives Claude no wider view than the paralegal's own. Claude sees only what the user can already see in Sandstone. Within that view, it can look up six kinds of records: requests, tasks, documents, companies, people and teams. He can therefore ask Claude to find the vendor's request, the related tasks and the team, provided those records are visible to him in Sandstone. Anything hidden from his account stays hidden from Claude.